**Worked example: reading the cursor and double-clicking with the Claude Messages API computer toolset**

Suppose an application uses the computer toolset of the Claude Messages API and handles two of its actions, `cursor_position` and `double_click`.

*Step 1: the cursor lookup.* The `cursor_position` action gets the current (x, y) pixel coordinate of the cursor. A call to it is represented by a `ComputerCursorPositionToolUseBlock`, which has this shape:

```
type: "tool_use"
id: string                 (pattern ^[a-zA-Z0-9_-]+$)
caller: ToolUseCaller
input: ComputerCursorPositionInput
name: "cursor_position"
toolset_name: "computer"
```

The application can recognize the block from `name` and `toolset_name`. The `caller` field tells it which party invoked the call, either the model directly or a server tool on the model's behalf.

*Step 2: a double-click at a chosen point.* `ComputerDoubleClickInput` double-clicks the left mouse button. This input targets a point 250 pixels from the left edge and 480 pixels from the top edge:

```json
{ "coordinate": [250, 480] }
```

The array must contain exactly two numbers.

*Step 3: a double-click where the cursor already is, with keys held.* Because `coordinate` is optional, it can be dropped, and the current cursor position is then used. The optional `text` field, a string or null, gives a key combination to hold down during the action:

```json
{ "text": "ctrl+shift" }
```

With this input, the double-click happens at the cursor's present location while ctrl and shift are held. Single keys such as `"ctrl"` or `"shift"` are also valid values for `text`.